Developers with an application written on the OpenAI Agents SDK need to know what replaces primitives such as `@function_tool`, guardrails and `Runner.run` on the Claude side. The Claude Cookbooks work through that mapping with one expense-approval agent, keeping both SDKs running live during the port. Along the way the example handles custom tools, guardrails on input and output, multi-turn sessions and durable resume. The notebook is `04_migrating_from_openai_agents_sdk.ipynb`, the Claude Agent SDK recipe numbered 04 and titled "Migrating from the OpenAI Agents SDK."